**Can someone give me a full curl command for deleting a Managed Agents session via Bedrock?**

This command calls Delete Session (Amazon Bedrock), part of the Claude API beta:

```bash
curl https://bedrock.$AWS_REGION.amazonaws.com/anthropic/v1/sessions/$SESSION_ID \
    -X DELETE \
    -H 'anthropic-version: 2026-10-21' \
    -H 'anthropic-beta: managed-agents-2026-04-01' \
    --aws-sigv4 "aws:amz:$AWS_REGION:bedrock" \
    --user "$AWS_ACCESS_KEY_ID:$AWS_SECRET_ACCESS_KEY" \
    -H "x-amz-security-token: $AWS_SESSION_TOKEN"
```

Set five shell variables before running it: `AWS_REGION`, `SESSION_ID`, `AWS_ACCESS_KEY_ID`, `AWS_SECRET_ACCESS_KEY` and `AWS_SESSION_TOKEN`. The region appears twice, once in the hostname and once in the AWS SigV4 signing string. `SESSION_ID` is the unique identifier of the session, and that session is deleted permanently. On success you receive HTTP 200 and a JSON body with `type` set to `"session_deleted"`.